**Reclaiming disk space from one's own sessions**

Disk space taken by a user's own sessions can be reclaimed from inside Claude Desktop on third-party (3P), as long as those sessions aren't pinned. The cleanup is permanent from the user's side, because the resulting deletions can't be reversed. The place to do it is the **Storage** window, which shows Claude's disk usage on the device and requires Claude Desktop 3.6556.1 or later.